Someone working with Claude Models on Google Cloud (Anthropic managed) can authenticate terminal requests using Google Cloud credentials. A developer holding an API key can use that key, and Workload Identity Federation is available as well. Each of these is an authentication option of the `ant` CLI for the Claude API, usable in place of the browser sign-in that `ant auth login` performs.